To cut the output tokens that Claude 3.7 Sonnet spent on tool calls, a developer in March 2025 attached one beta header to the tool use request and, if using the SDK, switched to the beta SDK. The two identifiers involved were the header and the beta SDK entry point:

```
token-efficient-tools-2025-02-19
anthropic.beta.messages
```

Three platforms carried the beta as of Anthropic's March 13, 2025 announcement: the Anthropic API, Amazon Bedrock and Google Cloud's Vertex AI. The feature these steps turned on was token-efficient tool use.